**Limits of SDK auto-resume**

An SDK auto-resume helper for Resumable Messages (Claude API, beta), such as Python's `BetaAutoResumeMiddleware`, does not promise a finished turn. The response it returns can be unfinished for two reasons. The turn may use up the limit on resuming requests that was set when the client was created, or a response may stop without a resumption token. The application should therefore check the last response before treating the output as complete.